The lbo-model skill, in the model-builder plugin of Anthropic's financial-services GitHub repository, instructs Claude: "Never present a completed model without having checked in at each section". Its reason is that catching a wrong cell reference where it occurs is faster than tracing it backwards from a broken IRR. The skill also tells Claude to fix errors found during verification before moving to the next part of the LBO (Leveraged Buyout) model, to ask before proceeding if the template structure is unclear, and to confirm the user's preference when their requirements conflict with the template.